**Welcome note for an engineer joining the Linked billing integration**

Hello, and here is the background you need for your first week.

Linked billing lets our app bill Claude usage to a customer's own Claude organization. It rests on Claude Platform OAuth, which Anthropic offers as a Beta Service. That means prerelease software, provided under our agreement with Anthropic (such as the Commercial Terms of Service) and the Service Specific Terms. Expect that endpoints, parameters and behavior can change during the beta, and remember that it might not be suitable for production use.

There are two ways to bill a customer, and the deciding question is whose code makes the call. When all customer-billed requests leave from our own back end, we bill customers as our operator service account and need no per-customer credentials. When code we don't fully control calls Claude for a single customer, as in an agent's sandbox or a single-tenant deployment, that code gets the customer's own OAuth access token.

You will see the word *connection* everywhere. It is the record that ties a customer's Claude organization to one of our user profiles. The code exchange at link time hands back its connection ID together with the customer's OAuth tokens.

A refresh token is included only if **Offline access** is on for our app and the customer approved `billing:attribution offline_access`. If someone approved without `offline_access`, ask them to approve again. That replaces their connection, and no unlink is needed.

The operator service account never goes away entirely. It still sends requests to endpoints that a customer token doesn't cover, requests we pay for ourselves, and requests that use billable code execution, since those can't bill a customer.